The `Anthropic` package is the official Anthropic SDK for C#, used to call the Claude API. The `dotnet add package` command adds it to a project. Afterwards, a `using Anthropic;` directive makes `AnthropicClient` available in the file, and that client is the object through which requests are sent.

```bash
dotnet add package Anthropic
```

```csharp
using Anthropic;

AnthropicClient client = new();
```